**ARN format for Claude Platform on AWS workspaces**

`arn:aws:aws-external-anthropic:…` is the start of the Amazon Resource Name (ARN) that identifies a workspace, the primary IAM resource on Claude Platform on AWS. AWS IAM policies use the ARN to grant or deny access to that specific workspace. The template is:

```text
arn:aws:aws-external-anthropic:{region}:{account-id}:workspace/{workspace-id}
```

Fill `{workspace-id}` with the `wrkspc_`-prefixed ID that API calls send in the `anthropic-workspace-id` header. A completed ARN looks like this:

```text
arn:aws:aws-external-anthropic:us-west-2:123456789012:workspace/wrkspc_01AbCdEf23GhIj
```